Clarivate IPOne CompuMark Trademarks is a plugin listed in the Claude marketplace on claude.com. Its listing page carries an "Add to Claude" button, through which the plugin can be added to Claude. The tagline shown under the plugin's name reads "Trusted Trademark Intelligence from Clarivate CompuMark." The listing describes the underlying service as the Clarivate IPOne CompuMark Trademark MCP server.